# How to delete your stored monthly recaps in Claude

Claude saves the monthly recap, its summary of how you have used Claude, so that you normally see the same one on every device. The feature exists on Free, Pro, Max and Ultra plans.

1. Open the Reflect page. On the web and Claude Desktop, the updated Settings layout puts it under **Settings > Wellbeing**, where you select "View" under **Reflect**; the older layout has **Settings > Reflect**. On iOS or Android, open Settings and tap "Reflect." If you don't see it there, install the newest version of the app, and note that iPhone and iPad need iOS 26 or later for now.
2. Go to the last item on the page, "Delete stored reflections," and select it.
3. Confirm by selecting "Delete."

The action can't be undone. It removes the stored recaps of the account you are using, for every period and on all your devices, although in some cases a recap can stay stored for longer.

You can do this with memory on or off. Switching memory off is no substitute for it, since that only hides stored recaps.

Four things survive the deletion: your chats, your goals, the ratings and notes you sent as feedback, and the record of the time you have Claude open. If memory is still on, a new recap may be generated when you next open the page.

Recaps can also be removed in other ways. A recap's storage ends when a chat or session that it used is deleted or when you delete your account, and a newer recap for the same months can replace or remove it. The exception about longer storage applies to these routes too.